**Starting to use a newly connected service in Claude Tag**

To try a service right after an admin connects it, open a new thread somewhere the connector applies, since a fresh thread picks up the connector with no extra step. For an MCP server, that is where Claude can call the server's tools. This behavior covers the custom connectors that admins add in Claude Tag, including those using the **MCP Connector** credential type.